`/matter-update`, a skill in Anthropic's litigation-legal plugin, writes each event to `~/.claude/plugins/config/claude-for-legal/litigation-legal/matters/[slug]/history.md`, where `[slug]` identifies the matter. The most recent entry goes at the top, directly under the `---` that follows the header. Entries follow the template below, with the "Fields changed" block omitted if no fields changed and the related document's path given if one was provided:

```markdown
## [YYYY-MM-DD] — [Event type]: [short title]

[Paragraph summary.]

**Fields changed:**
- [field]: [old → new]
- [field]: [old → new]

**Related doc:** [path, if provided]
```